A compliance obligation stated with confidence but wrongly ends up in a board memo, which is one argument against generating EU AI Act obligations automatically from a system's role and tier. A second is that mapping to articles is complex while the Act is phasing in through 2027. A third is ownership: the obligation analysis belongs to the lawyer, for whom the inventory serves as a registry. These are the stated reasons the ai-governance-legal plugin's `/ai-inventory` skill does not auto-derive obligations.